# Questions and answers: workspace administration permissions on Claude Platform on AWS

**Which IAM actions manage workspaces?**
Claude Platform on AWS defines five, all prefixed with `aws-external-anthropic`:

| Method and route | Action |
| --- | --- |
| `GET /v1/organizations/workspaces` | `ListWorkspaces` |
| `POST /v1/organizations/workspaces` | `CreateWorkspace` |
| `GET /v1/organizations/workspaces/{id}` | `GetWorkspace` |
| `POST /v1/organizations/workspaces/{id}` | `UpdateWorkspace` |
| `POST /v1/organizations/workspaces/{id}/archive` | `ArchiveWorkspace` |

**Why does the list have no delete action?**
Archiving is the only form of removal that workspaces support. A policy denying `aws-external-anthropic:Delete*` therefore still lets an otherwise authorized principal archive one.

**Which action attaches a customer-managed encryption key (CMEK) to a workspace?**
Either `CreateWorkspace` or `UpdateWorkspace`. Attaching an already registered AWS KMS key is treated as a workspace operation.

**Is the workspace action sufficient for attaching the key?**
No. The attaching principal additionally needs three AWS KMS permissions on that key: `kms:DescribeKey`, `kms:Encrypt`, and `kms:Decrypt`.

**Does `RegisterKey` let a principal attach keys?**
It does not. `RegisterKey` belongs to the external key actions, along with `GetKey`, `ListKeys`, `UpdateKey`, and `DisableKey`, and these maintain the organization's record of registered KMS key ARNs.

**Can an administrator's key registration rights be limited to one workspace?**
No. External key actions are account-scoped, so a workspace ARN in the statement has no effect and the grant must use `Resource: "*"`. `ListWorkspaces` is account-scoped as well.